# Review of a rollout plan for Claude Desktop v20.24353.0

An administrator submitted this plan for deploying the Claude Desktop release of 2027-01-05 to Windows computers.

```text
1. Run Claude Setup with --exe as SYSTEM.
2. Keep the egressProxyPacUrl script as is. It sends Microsoft Graph direct.
3. Update first; install the proxy's certificate in WSL afterward.
4. SSH host record: helper version to be filled in.
```

**Line 1: change it.** In v20.24353.0, Claude Setup with `--exe`, run as administrator, stopped installing as SYSTEM. It also stopped installing in a scheduled task without a desktop and on another account's desktop. Drop `--exe` and keep SYSTEM, because that combination installs the package for everyone.

**Line 2: check it.** The `egressProxyPacUrl` setting points to the script that chooses between the proxy and a direct connection for each host. A script that sends Microsoft Graph direct is exactly the case that the release changed: the built-in Microsoft 365 connector started following the script for its other hosts as well. Confirm that the proxy can carry Microsoft sign-in, SharePoint, and `*.svc.ms`. If it can't, have the script return `DIRECT` for them.

**Line 3: reverse the order.** The release put Code sessions in WSL (Windows Subsystem for Linux) on the proxy named by `egressProxyUrl` or `egressProxyPacUrl`. For a proxy that inspects TLS, the certificate should be in the WSL distribution before the update.

**Line 4: fill it in.** The SSH helper version given for this release was `b1ed95ffed62b0c8bc4407649cafdd5df48a5df8`. Add the SSH host launcher contracts beside it: contract 1 covers sessions, and contract 2 covers plugin commands.